**Writing a go-live checklist for an agent that replays Claude's thinking blocks. One line on `prefix_mismatch_behavior`?**

Set it explicitly, then monitor the outcome. The field controls what the Claude API does when the preserved-thinking prefix check finds that the conversation before a `thinking` block was changed: `"error"` returns a 400, and `"drop_block"` (which needs `adaptive` thinking) drops the block. Defaults differ by model and by surface, so an unset field has no single meaning. It can mean the check is only recorded, and a later request can get the 400 instead. After choosing a value, watch the mismatch entries or the 400s. Send the `thinking-binding-controls-2026-08-01` beta as well: without it the response has no `input_transformations` and drops are silent.